A locked-down meeting device calls for fewer controls and a predictable lifecycle. One React Native Meeting SDK pattern addresses this by running the app in constrained device mode, cutting back the meeting controls through meeting flags and settings, and enforcing a deterministic `init -> join -> cleanup` sequence on each session. The partner-built Zoom plugin in the knowledge-work-plugins GitHub repository calls it the "Kiosk-style controlled join flow".